**Our company is on Claude Enterprise. Is there a way to stop people from running certain models in Claude Code without pushing a settings file to every machine?**

Yes. Organization admins on a Claude Enterprise plan can disable individual models in the claude.ai admin console, and that limits which models members can run in Claude Code. The feature is called organization model restrictions, and it needs Claude Code v2.1.187 or later. Claude Code gets the restriction with the account's entitlements when it authenticates, so it doesn't depend on a settings file. It reaches sessions on the Anthropic API and LLM gateway deployments only, and Haiku models can't be disabled this way.